The Implementation Quality checklist in the Python guide of Anthropic's mcp-builder skill contains two items about errors. One asks that error handling be implemented for all external calls that an MCP server makes. The other asks that error messages be "clear, actionable, and educational". Elsewhere the same guide recommends catching specific exception types such as `httpx.HTTPStatusError` rather than a generic `Exception`, and centralizing error handling logic in utility functions.